Two kinds of output can be left behind on a cluster or server after standalone Claude Science app access ends: results of a job that hadn't finished, and files larger than about 100 MB. Retrieving them starts with locating the scratch directory the app used; if you're unsure, check `$SCRATCH`, `$WORK`, `/scratch/$USER`, `~/scratch`, or `~/.claude-science-scratch`. Wait for the job to complete, log in, and run the listing below, which puts the most recently changed job folder at the top. Each job has a folder of its own, and you copy your files out of it.

```
ls -lt <scratch directory>/.claude-science/jobs/
```